Orders flow normally through a wholesale bakery's ordering assistant. Cafés get correct answers and nothing has crashed, yet each month since autumn has cost more than the one before for similar traffic. The developer remembers confirming, on the day it shipped, that the long product list was being reused.

This matches the costliest way prompt caching fails on the Claude API in production: silently. Prompt caching serves a repeated prompt prefix from cache, and a miss raises no error. The request succeeds and the bill is higher. The usual cause is a regression and not a poor first implementation. Caching worked when it was written, then a later change to prompt assembly made every request miss, which can go unnoticed for months.

The developer should read `cache_read_input_tokens` in the `usage` object of current responses. Zero across repeated requests with identical prefixes means a silent invalidator is at work.